Two administrators or scripts might each change the GitHub repository lists of one Claude Tag Bundle. The outcome follows a simple ordering rule: of the two updates, the later takes effect. This rule belongs to the Claude API's beta Update Bundle Repositories endpoint, `POST /v1/organizations/claude_tag/bundles/{bundle_id}/repositories`, which sets a Bundle's write-access list (`repositories`) and its read-only list (`read_only_repositories`).